Ninety days after someone saves an attestation (a recorded statement about a security control) on the claude.ai Security posture page, it stops being in effect, unless that person chose to save it without an end date. Clearing or changing the attestation also ends it, without waiting for the date. In Security posture data from the Compliance API, this end date is named `review_date`.